Opening a Claude chat that another person shared takes two steps: follow the link in the invite email, then sign in using the address that received the invite. A recipient with two accounts might be signed into the wrong one, and the link won't open the chat for it. In that case the page names the account currently in use so they can change to the invited one, and the message they see is "You need access."